**Measuring review activity across an organization**

How many pull requests did Claude review each day, what was spent each week, how many comments auto-resolved after someone addressed the issue, and how do reviews and resolved comments split by repository? Four panels answer these questions in order: PRs reviewed (for the selected time range), Cost weekly, Feedback and Repository breakdown. Team and Enterprise organizations using Code Review for Claude Code find them in the Code Review analytics dashboard at https://claude.ai/analytics/code-review.